**What a message `id` and `created_at` guarantee**

A message `id` in a Claude Enterprise Compliance API local session transcript stays the same for as long as the turn is retained. `created_at` offers less for ordering. It holds the timestamp of the inference call the message was reconstructed from, and every message from that call gets the same value. Consecutive messages therefore often match, so keep them in the order the endpoint returned.

```json
[
  { "id": "clsm_01J4KpLmNoPqRsTuVwXyZaBe", "role": "user", "created_at": "2026-07-09T14:02:38Z" },
  { "id": "clsm_01J4KpLmNoPqRsTuVwXyZaBf", "role": "assistant", "created_at": "2026-07-09T14:02:38Z" }
]
```